An engineering lead reading through the Anthropic SDK for Python notices tests whose only purpose is to complain when a hand-written list falls out of step with generated code. He asks whether this is the intended long-term design, and whether his team may skip such tests if it is not.

The CLAUDE.md guide of the anthropic-sdk-python repository calls these tripwire tests and describes them as a stopgap. Most of the SDK is generated from the OpenAPI spec, and the goal is for the generator to emit anything that depends on generated output, so that a spec change updates it directly. Each tripwire goes away once the generator produces the code it guards.

That answers his first question, and the guide answers the second in four words: "Until then, write them." As long as a list is still written by hand, his team adds the tripwire for it.